**Q: One shared client handles fast mode for Claude Opus 4.8, Opus 5, and Opus 5.5. Do I need per-model logic for the beta header?**

Always sending `fast-mode-2026-02-01` covers all three. As of October 15, 2026, the rules were:

- **Claude Opus 5.5:** the header was no longer required, and requests that still include it keep working.
- **Claude Opus 5 and Claude Opus 4.8:** fast mode remained in research preview, so fast mode requests had to keep the header.

Dropping the header everywhere is the change to avoid. If you want to remove it, do so only for requests to Claude Opus 5.5.